**Our dependency bot merges minor updates of `@anthropic-ai/sdk` every week. Will that eventually carry us onto a newer Claude API version?**

Minor updates won't do it. Each request to the Claude API is made under an API version, and the Anthropic TypeScript SDK uses the one that was current when its major version came out. A minor update leaves you on the same major version, so the API version stays where it was. The way a TypeScript project adopts a newer API version is to upgrade `@anthropic-ai/sdk` to a new major version. For example, SDK 1.0.0 is the first release that sends requests with API version `2026-10-21`, and the guide "Migrating to API version 2026-10-21" explains how to make that upgrade.